**Q: I'm new to this and don't quite get the point. What problem is the memory-management skill in Anthropic's productivity plugin actually trying to solve?**

Its stated goal is to "transform shorthand into understanding." The skill illustrates this with a made-up request, "ask todd to do the PSR for oracle", which it says is meaningless without memory. With memory, the request is decoded as:

```
"Ask Todd Martinez (Finance lead) to prepare the Pipeline Status Report
 for the Oracle Systems deal ($2.3M, closing Q2)"
```

In that fictional example, "todd" resolves to a specific person who prefers Slack, "PSR" to a weekly sales document called the Pipeline Status Report, and "oracle" to the Oracle Systems deal rather than the company. The skill is part of the anthropics/knowledge-work-plugins repository.